# Troubleshooting Claude Code: a monorepo skill is missing from the `/` menu

**Symptom.** You started Claude Code at the root of a monorepo. A skill (a folder with a `SKILL.md` instruction file) exists in `apps/web/.claude/skills/`, but typing `/` doesn't show it and invoking it by name fails.

**Cause 1: the skill sits below your starting directory.** At startup, Claude Code reads `.claude/skills/` in the directory where you launched it and in each parent up to the repository root. Folders further down, called nested skills, are not loaded then. They load the first time Claude reads or edits a file in that subdirectory and remain for the rest of the session. To get them earlier on Claude Code v2.1.257 or later, run:

```text
/add-dir apps/web
```

**Cause 2: the sandbox is on, or was on earlier in this session.** With the Claude Code sandbox enabled, working on files in `apps/web/` doesn't load its nested skills. Turning the sandbox off doesn't restore that loading until you restart. Start Claude Code inside the subdirectory, or move the session there:

```text
/cd apps/web
```

On v2.1.246 or later, `/cd` adds the project skills of the new directory.

**Cause 3: the folder belongs to a different git repository.** If you see `that repository isn't trusted yet`, Claude Code skipped skills that live in another repository, for instance a submodule or a clone placed inside your project. Trusting your project does not cover it. Trust that repository separately, and its skills become usable.